**Q: I need to call Claude from code and pay via AWS Marketplace. Is Claude Enterprise on the Marketplace the thing to buy?**

No. Claude Enterprise procured through AWS Marketplace is a plan for claude.ai, the Claude chat product, and it is not an API platform. It is managed at claude.ai.

For API access billed through AWS Marketplace, the product is Claude Platform on AWS, which is managed in the Claude Console and the AWS Console. The shared Marketplace channel makes the two easy to confuse, but their account and migration behavior differ, so guidance written for Claude Platform on AWS doesn't describe Claude Enterprise. For the Enterprise plan, see the Claude Help Center at https://support.claude.com.